Pleasure at extending the offer, a request to review and sign when the candidate can, and an invitation to ask questions: those three points make up the short message that accompanies an offer letter in DocuSign. It runs two lines, is warm in tone and uses the candidate's first name. Above it sits the subject `Offer of Employment — [Role Title] at [Company Name]`. Claude is given this format by job-post-builder, a skill in Anthropic's Small Business plugin.